**We validate Claude's replies against a schema after the fact and retry on failure. I assumed the Claude API had nothing built in for this. Still true?**

That assumption is mistaken. The Claude API has a Structured Outputs feature that provides schema enforcement, and you request it through `output_config.format`. Enforcement involves a grammar, and that grammar is compiled and cached. So there are three topics to learn before you rework your retry loop: how to use `output_config.format`, how schema enforcement works, and how grammar compilation and caching behave. The Structured Outputs documentation on Claude Platform treats all three, and it is the place to confirm the exact request shape before you change production code.